**Long fixed product manual, then a different customer question each call. Where does `cache_control` go?**

On the manual. With Claude API prompt caching, cache writes occur only at the block you mark, so choose the last block that stays identical across requests. Every later request then reads that same entry, and one breakpoint is usually all you need. In the Python SDK:

```python
client = anthropic.Anthropic()

response = client.messages.create(
    model="claude-opus-5-6",
    max_tokens=1024,
    system=[
        {
            "type": "text",
            "text": "Product manual: [full manual text]",
            "cache_control": {"type": "ephemeral"},
        }
    ],
    messages=[{"role": "user", "content": "How do I reset the device?"}],
)
```

Marking other blocks is safe, but it can be useless. A breakpoint on something that changes every request, such as the customer's incoming message or a timestamp, writes a fresh entry each time and never hits. Keep it before any such block.